**Should I leave the gateway CA key on the sandbox host after setting up openshell-policy?**

No, move it off the host. The openshell-policy architecture in anthropics/claude-quickstarts states that nothing needs the CA key after `make pki` has run. The OpenShell gateway's CA key and JWT signing key sit in `state/openshell/pki` and are held by the gateway. Between them they can mint client certificates and forge a sandbox's identity, and with that identity its log stream and its proposals, the requests a sandbox makes for more access. In the design, neither key ever reaches a sandbox.